**Decision guide: is Backlog MCP Server relevant to your team?**

Backlog MCP Server is a plugin in the Claude marketplace. Three questions cover what its listing tells a prospective user.

**1. Does your team work in Nulab's Backlog?**

The plugin's purpose is to link Claude with Backlog, so it is relevant to people whose work lives there. Backlog is Nulab's platform for managing projects, tracking issues and working with Git/SVN version control. According to the Backlog MCP Server listing, it is "used by teams worldwide."

**2. Is the work you want to do among the things the plugin manages?**

The listing names what can be handled without leaving a conversation with Claude: "Manage projects, issues, comments, wikis, and version-control activity directly from your conversations." A team member who wants to deal with Backlog issues and their comments while talking with Claude falls within that list. So does someone whose interest is the team's wikis, its projects or its version-control activity.

**3. What does the listing say about the developer?**

The Claude marketplace shows a developer tier for the plugin, and Backlog MCP Server is in the "Verified" tier. A plugin with that tier comes from a developer whose identity has been verified by Anthropic. The definition shown on the listing concerns who the developer is. The listing's "Made by" field shows "Unknown".

**Reading the answers**

A yes to the first two questions means that the plugin's stated function matches the need: it puts Backlog's projects, issues, comments, wikis and version-control activity within reach of a Claude conversation. The third answer adds that Anthropic has verified the identity of the plugin's developer.